# Glossary: data handling vocabulary for Claude in Microsoft Foundry

**Hosting option.** Microsoft Foundry offers Claude in two ways, Hosted on Azure and Hosted on Anthropic. The entries below apply to both.

**Data use terms.** These are Anthropic's terms for calls made to Claude through Foundry. Microsoft's terms apply at the same time, to your use of Foundry, so a Foundry customer works under two sets of terms.

**Commercial Terms of Service and Data Processing Addendum.** These two documents set out Anthropic's data use terms. They are published at https://www.anthropic.com/legal/commercial-terms and https://www.anthropic.com/legal/data-processing-addendum. A customer who negotiated an agreement with Anthropic that covers Foundry reads that agreement instead.

**Account identifiers.** Microsoft sends Anthropic values that identify your Azure account on each Foundry call. Among them are the tenant, the subscription, and the Foundry resource that the call went to.

**Legacy zero data retention (Legacy ZDR).** This is one of the data handling arrangements that Anthropic offers. On Foundry it is off unless Anthropic has enabled it for your Azure subscription. Eligible customers can request it under either hosting option, and Anthropic must approve the request.

**Protected health information (PHI).** An organization that handles this kind of data uses HIPAA readiness for its Foundry calls.

**HIPAA readiness.** This is Anthropic's arrangement for organizations that handle PHI, and such an organization does not also need Legacy ZDR. The arrangement leaves out Claude Code through Microsoft Foundry and has further exclusions, which you should check before sending any PHI.